A graduate student is writing a helper that saves the spreadsheets Claude builds for his thesis and prints how large each one is. Guessing at attribute names, he writes `content.content` to get the bytes and `info.size` to get the size.

Both guesses are the ones that the Claude Skills Cookbook flags in its Python examples for the Files API, the interface that downloads files created by Skills. For downloaded content, the cookbook says to call `.read()`, not `.content`. For the size in a file's metadata, it says to use `size_bytes`, not `size`. His helper, corrected to match the cookbook:

```python
content = client.files.download(file_id="file_abc123...")
with open("output.xlsx", "wb") as f:
    f.write(content.read())  # Use .read() not .content

info = client.files.retrieve_metadata(file_id="file_abc123...")
print(f"Filename: {info.filename}, Size: {info.size_bytes} bytes")  # Use size_bytes not size
```